Someone arriving at a law school clinic can describe what is wrong without knowing which area of law it falls under. For that reason Anthropic's legal-clinic plugin begins intake by asking "Tell me what's going on — what brought you to the clinic today?" and picks a template based on the reply. A family client might bring up domestic violence, or a housing client their immigration status; if the clinic covers multiple areas and the problem spans them, every relevant area gets recorded. This is practice area routing, the first step of the `/legal-clinic:client-intake` skill's workflow.